**Declaring an MCP server and granting its tools in Claude Managed Agents**

Giving an agent a GitHub MCP server takes two pieces in the agent definition. The first declares the server:

```json
"mcp_servers": [{ "type": "url", "name": "github", "url": "https://mcp.example.com/github" }]
```

The second, placed in `tools`, grants it and sets the permission policy:

```json
{
  "type": "mcp_toolset",
  "mcp_server_name": "github",
  "default_config": { "permission_policy": { "type": "auto" } }
}
```

Choosing `auto` (server evaluation of each call) means requests to that outside service may execute without anyone reviewing them. The granting entry is an `mcp_toolset`.